**A session from a couple of months ago vanished from `/resume` in Claude Code with no warning, but I still see some other old files on disk. Is something broken?**

Both things are consistent with how retention works. Claude Code deletes session transcripts and other application data once they pass the `cleanupPeriodDays` setting, which defaults to 30 days. The deleting is done by a background sweep that shows no message, and once a transcript is gone, its session no longer appears in the `/resume` picker.

The leftover files have a simple explanation too: Claude Code sometimes delays or skips the sweep, so files can outlast the configured period. Treat `cleanupPeriodDays` as the age at which data becomes due for deletion, not an exact deadline. If you want sessions to stay resumable longer, raise the value.